A developer writing a virtual camera for a telehealth vendor's Windows client is unsure where he gets the object that sends frames, and what size those frames should be. In the Zoom Video SDK for Windows, both arrive in `IZoomVideoSDKVideoSource::onInitialize`. It receives an `IZoomVideoSDKVideoSender*`, a list of supported capabilities as `IVideoSDKVector<VideoSourceCapability>*`, and a suggested `VideoSourceCapability&`.

The "Send Raw Video" example in the Zoom plugin of Anthropic's knowledge-work-plugins repository keeps the sender and takes the suggested values. Its constructor starts at 1280x720 and 30 fps, and these lines replace those defaults:

```cpp
void VideoSource::onInitialize(IZoomVideoSDKVideoSender* sender,
                                IVideoSDKVector<VideoSourceCapability>* support_cap_list,
                                VideoSourceCapability& suggest_cap) {
    m_sender = sender;
    m_width = suggest_cap.width;
    m_height = suggest_cap.height;
    m_fps = suggest_cap.frame;
}
```

The frame rate is in the field named `frame`.